Lena sells home textiles and is preparing to put a new line of rugs on Wayfair. Earlier listings went up with fields left empty, and this time she wants to know exactly what each product lacks before she submits anything.

Channel readiness audits are one of the jobs that the Merchkit plugin for Claude covers. According to Merchkit's Claude marketplace listing, it shows exactly which attributes a product is missing for Wayfair, Amazon, Google Shopping, or any other channel the user sells on, and it names the specific issues to fix. Lena can connect Merchkit to Claude, ask about the rugs' readiness for Wayfair, and get the missing attributes for each product along with the problems to correct. She could repeat the check for Amazon or Google Shopping if the rugs go there next.